An open-source developer named Tomás publishes a Claude Code plugin called `code-formatter`. A stranger opens an issue: their own plugin builds on his, they want to ask for a particular range of his versions, and his repository has only ad hoc tags such as "latest-good".

The fix is on Tomás's side. In Claude Code, a plugin's entry in a marketplace catalog (`marketplace.json`) can depend on other plugins with a version range, and those ranges are resolved against git tags named in the `<plugin>--v<version>` pattern. Tomás should tag each release that way, so every tag begins with `code-formatter--v` and ends with the release's version. With those tags in place, plugins that depend on `code-formatter` can resolve its versions. This matters across catalogs too, since an entry can depend on a plugin from a different marketplace.